**Caching when requests are more than five minutes apart**

Five minutes is how long the Claude API keeps a cached request prefix by default, with the clock renewed every time the prefix is used. Traffic with longer gaps between requests can extend that lifetime to one hour, at a write price of double the normal input price. This Python line applies the longer lifetime to a list of tool definitions named `TOOLS`:

```python
TOOLS[-1]["cache_control"] = {"type": "ephemeral", "ttl": "1h"}
```

The prompt caching option responsible is `"ttl": "1h"` inside `cache_control`.